With no earlier run behind it, a verifier has no saved tree size for Anthropic's Access Transparency log, and it reads the current signed checkpoint straight from the checkpoint endpoint. From the second run onward the route changes. The verifier starts from the tree size it stored and makes a request whose response contains the latest checkpoint together with evidence linking it to the saved one. That request is for a consistency proof, available through the Compliance API while the transparency log is in beta.